Step 3, "Prior-Year Tax Look-Back," of the `estate-and-tax-brief` skill in Anthropic's Claude for Financial Advisors plugin has Claude pull two things from the estate platform, for example Wealth.com. The first is a look-back report of the filed year's actuals: filing status, AGI (adjusted gross income), taxable income, federal and state income tax, capital gains, dividends and deductions. The second is that year's tax constants: federal and state bracket tables, plus any other constant the report carries, such as a standard deduction or capital-gains breakpoints.